Finding a tool call among the content blocks of a Claude response is not enough reason to execute it. The response may have stopped in a way that truncated the call. A manual loop written with the Claude Go SDK therefore resumes paused turns (`pause_turn`), breaks out on all remaining stop reasons but one, and runs tools only for that one. The constant it compares `resp.StopReason` against is `anthropic.StopReasonToolUse`.